**WebFetch silence limit in Claude Code 2.1.336**

WebFetch, the Claude Code tool that retrieves data from a site, received a shorter wait in version 2.1.336 (December 3, 2026). It was changed to give up once a site had sent no data for 30 seconds, where earlier versions waited a minute or more. The limit is controlled by the environment variable `CLAUDE_CODE_WEBFETCH_SILENCE_MS`: setting it changes the limit, and a value of 0 turns the limit off.

```bash
export CLAUDE_CODE_WEBFETCH_SILENCE_MS=0
```